**LetsFG's destination, profile and account tools**

Besides its flight and hotel tools, LetsFG, a travel booking plugin in the Claude marketplace, lists tools for destinations, the traveller's profile and the account. The destination tools are `explore_destinations` and `present_destinations`. Preferences are covered by `add_preference`, `get_preferences` and `remove_preference`. The remaining names in this group are `get_traveller_profile`, `edit_my_details`, `change_payment_method` and `answer_booking_question`.